Questions about how ngrok treats traffic, such as what counts as an endpoint or what happens to traffic at the edge, call for reference material on ngrok's traffic model. Agent, cloud and internal endpoints belong to that subject, as do bindings and the HTTP, TLS and TCP protocols. Within Ngrok Agent Skills, a plugin in the Claude marketplace, that reference is the skill named ngrok-engine.